**Worked example: finding the `bash` and `edit` permission policies with Terraform**

An engineer wants to see how the `bash` and `edit` tools are configured on Claude Managed Agents. The `anthropic_beta_agents` data source of the Anthropic Terraform provider (public beta) exposes this as read-only data. The configuration below fetches at most ten agents and outputs each agent's tools by agent ID.

```hcl
terraform {
  required_providers {
    anthropic = {
      source = "anthropics/anthropic"
    }
  }
}

data "anthropic_beta_agents" "sample" {
  max_items = 10
}

output "tools_by_agent" {
  value = { for a in data.anthropic_beta_agents.sample.items : a.id => a.tools }
}
```

Reading the result takes three steps.

First, the engineer looks inside a tool entry for `agent_toolset_20260401` and opens its `configs` list. Every entry of that list has eight nested attributes, each named for a tool: `bash`, `edit`, `glob`, `grep`, `read`, `web_fetch`, `web_search` and `write`.

Second, the engineer picks out `bash` and `edit`. Both have an `enabled` attribute, which is a Boolean, and a `permission_policy` attribute, described as "Permission policy for tool execution."

Third comes the policy itself. For either tool, `permission_policy` is not a String. It is of type Attributes and holds three nested attributes: `always_allow`, `always_ask` and `auto`. None of the three lists any fields, so the schema goes no deeper than a path such as `items.tools.agent_toolset_20260401.configs.bash.permission_policy.always_ask`.